An on-call developer for a contract-drafting product sees two oddities after a teammate enabled automatic continuation of Claude replies. A call with `max_tokens=1024` returned more text than that figure suggests, and another ran longer than its configured timeout. A third call raised an error partway through.

All three match how `BetaAutoResumeMiddleware` (beta) works in the Anthropic Python SDK. The middleware finishes a turn that stopped early by sending further requests, and `max_tokens` and `timeout` apply to each of those requests separately. They do not cap the whole turn. To bound how far a turn continues, she sets `max_resumes`, the most times one turn is resumed, or supplies a `should_resume` function.

As for the error: when a request that resumes the turn fails, the original call raises that request's error, so her error handling around the call has to expect it.